For Claude Code Desktop SSH sessions, the place on the remote machine where git worktrees are created is chosen with `worktree.location`. Only the user file `~/.claude/settings.json` accepts it, which rules out project, local and managed settings. A separate need is letting background sessions make their edits in the working copy with no worktree involved. The key for that is `worktree.bgIsolation`, which all four kinds of settings file accept, including a project's `.claude/settings.json`.